An interactive connector, a connector that displays a live app inside a Claude conversation, lets the user work directly with the elements of its interface. Users can filter, sort or drill into data. They can toggle settings, check boxes and make selections. They can confirm and execute actions such as marking something complete, sending or saving, and they can expand and collapse content sections. Each connector's developer chooses which views and actions to support, so the controls vary by connector.